Drafting reviewer comments is a follow-up task for Claude in Claude.ai after it has verified a paper's statistics. Claude takes the statistical or methodological problems it found and frames them constructively, balancing specificity with encouragement. The resulting comments are clear about what needs correcting and encouraging about how to fix it, so that authors understand the issues without getting defensive.